**`APIKeys.List` and its page type (Anthropic Go SDK, beta)**

`client.Beta.Organization.APIKeys.List` sends GET /v1/organizations/api_keys with an `anthropic.BetaOrganizationAPIKeyListParams` query and returns `*pagination.Page[anthropic.BetaAPIKey]`. That return type differs from several neighboring beta services in the Anthropic Go SDK. The `List` methods for external keys, federation issuers, federation rules and federation rule workspaces return `*pagination.PageCursor[...]` instead of `*pagination.Page[...]`.

```go
client.Beta.Organization.APIKeys.List(ctx context.Context, query anthropic.BetaOrganizationAPIKeyListParams) (*pagination.Page[anthropic.BetaAPIKey], error)

// For contrast:
client.Beta.Organization.ExternalKeys.List(ctx context.Context, query anthropic.BetaOrganizationExternalKeyListParams) (*pagination.PageCursor[anthropic.BetaExternalKey], error)
```